**Two attributes compared: what removal does in `anthropic_beta_agent`**

In the Anthropic Terraform provider, deleting an optional attribute from an `anthropic_beta_agent` configuration does not always return it to its default. Two settings for the tools of a Claude Managed Agents agent show the difference.

| | `tools.agent_toolset_20260401.default_config.enabled` | `tools.custom.permission_policy` |
|---|---|---|
| Type | Boolean | Attributes |
| Default | true | `always_allow` |
| After removal | Current value is kept | Reset to the default, except on Amazon Bedrock |

The first attribute says whether tools are enabled and available to Claude by default. Suppose it was set to `false` and the line is then deleted. The value stays `false` rather than going back to true, but that state is not guaranteed to last, since editing or moving the list entry can reset it.

The second attribute is the permission policy of a custom tool, meaning a tool defined under `tools.custom`. The server evaluates this policy for each call and places its decision in `evaluated_permission` on the call's `agent.custom_tool_use` event. Suppose the policy was `always_ask` and is then deleted. In general the tool returns to `always_allow`.

Amazon Bedrock is where the two columns match. There, removing a custom tool's `permission_policy` keeps the current value, and the same warning applies as for `enabled`: an edit to the list entry, or a move of it, can reset the value.